A marketing coordinator who uses Claude apps on a Team plan, and never writes code, heard from a developer colleague that approval requests were going away. She wondered whether that applied to her too.

Anthropic addressed this in an October 22, 2026 update to its article on Claude Code's auto mode. It said auto mode would roll out the following week as the default for new sessions in most Claude apps on Pro, Max, and Team plans. Instead of asking the user to approve each action, an automated check reviews them: safe actions go ahead, and risky ones are blocked while Claude looks for another route. For Enterprise organizations, Anthropic said admins would get an email before auto mode became the default for them.